# Troubleshooting startup and clone problems on Claude Code self-hosted runners

These entries cover runners, the processes that execute cloud sessions in a Claude Code self-hosted environment (public beta, Team and Enterprise plans).

**The runner exits with `cannot create or write to base directory`.** This check runs at startup, ahead of registration. The base directory, set by `--base-dir` and normally `/workspace`, must be writable. Root runners create the default `/workspace` themselves. A non-root runner needs the directory created and owned by its user first, or `--base-dir` set to a directory that user owns.

**A session on a huge repository never starts.** A clone or fetch that takes over 30 minutes makes the session fail to start.

**Every session does a full checkout despite a pre-built clone.** This is expected with `--use-anthropic-git-proxy`. The runner sanitizes the clone's `.git/` before each session. The object store and shallow state survive, but the index is deleted, so a complete working-tree checkout replaces the near-instant reset. The runner still fetches into the existing clone and doesn't clone again. Pre-warmed submodules aren't supported in this mode.

**The pre-built clone has no refs.** Under the same flag, sanitizing removes `.git/reftable/` and keeps `.git/refs/`. A clone in git's `reftable` ref format loses its refs, so rebuild it in the `files` format.

**The supplied clone and its untracked files are gone.** Look for a self-hosted Agent Proxy combined with `--capacity 1`, a `--drain-grace-sec` above the default `0`, and no `--use-anthropic-git-proxy`. In that setup the runner deletes an HTTPS clone in `--base-dir` when its next session starts, then reclones through the Agent Proxy. Have sessions push before they end, and protect a clone by moving it outside `--base-dir` and passing its path to `--repository-folder`.